A board-meeting prep tool resends the same thick briefing pack with each question and lets customers choose a model. Its billing dashboard assumes that rereading stored prompt text always costs a tenth of normal input, and the estimates come out too high for the newer models.

That rereading is a prompt caching read, and its rate as a share of base input price varies by Claude model:

- 10% on Claude Sonnet 4.6, which is $0.30 per million tokens against $3 input
- 5% on Claude Opus 5.6, Claude Opus 5.5, Claude Sonnet 5.6 and Claude Sonnet 5.5
- 2.5% on Claude Fable 5.2, Claude Fable 5.1, Claude Mythos 5.2 and Claude Mythos 5.1

The dashboard should store a cache read percentage per model. On Claude Sonnet 5.6, for example, 5% of the $2 input price gives $0.10 per million tokens.